At ten in the morning, a helpdesk administrator pushes a settings change so that Claude Desktop connects to servers with the laptop's own secure shell program. An hour later, a bioinformatician who has been connected since eight reports that her session behaves exactly as before, and the administrator suspects the push failed.

Nothing has necessarily failed. The setting is `sshTransport` (Claude Desktop 1.52386.0 or later), which chooses the client for SSH remote sessions: `system-openssh` for the device's OpenSSH client or `builtin` for the app's built-in client. A change to it applies only to new SSH connections. Sessions that are already connected keep the client they started with, so the bioinformatician's morning session stays on its original client. To test the change, the administrator should look at a connection made after the new value reached the device.